Forty pages of transcribed parish records shrank to nothing in a genealogy app. Claude had been asked to correct one surname, the save step raised an encoding error, and the file on disk ended up empty.

The correction came through `str_replace`, a command of Claude's text editor tool (`str_replace_based_edit_tool`). Because the tool is client-side, the app's own Python code writes the edited text back, and an error during that write would leave the file empty. Passing `errors="replace"` to `open` deals with the encoding case: Python writes `?` in place of invalid Unicode and the save continues.

```python
new_content = content.replace(old_text, new_text)
with open(file_path, "w", encoding="utf-8", errors="replace") as f:
    f.write(new_content)
```

The cost is a possible `?` where an invalid character stood. A backup made before the edit is still advised for important files such as these transcriptions.